**Severity-tagged comments from Claude on a pull request**

A GitHub pull request may show inline comments from Claude, each attached to a particular line, labeled with a severity, and pairing an explanation with a suggested fix, while the check run holds a summary table. Duplicates have been removed and the issues ranked, so the reader sees a handful of real problems instead of a wall of nitpicks. Behind them are review agents that weighed the diff against the entire codebase. This is the output of Code Review, Anthropic's managed service for Team and Enterprise plans.